A data steward named Ingrid is archiving several years of assay results. She expects people to read them long after the original analysts have moved on, and she has to choose an output format for the conversion.

In the instrument-data-to-allotrope skill, from the bio-research plugin in Anthropic's anthropics/knowledge-work-plugins repository, the format suited to her goal is ASM JSON, where ASM stands for Allotrope Simple Model. It is the skill's default output. ASM JSON keeps the full semantic structure of the data, includes ontology URIs, and validates against Allotrope schemas.

The skill lists three uses for which ASM JSON is best: LIMS systems that expect ASM, data lakes, and long-term archival. Ingrid's project is the third. The skill's other format, a flattened CSV, is listed for quick analysis, Excel users and systems without JSON support.